# How to choose which lots a disposal consumes in TRES Finance

A cost basis strategy such as FIFO (first-in, first-out) normally decides which acquisition lot is used when an asset is disposed of. Spec-ID rules, also called specific lot disposal, override that default for particular transactions by naming the exact lot. The tres-cost-basis skill in the TRES Finance plugin for Claude Code manages them through GraphQL.

**View the current rules.** The `costBasisSpecIdRule` query can be filtered with `outflowSubTransaction_In`. For each rule it returns `outflowSubTransaction`, `disposedLotSubTransaction`, `amountToDispose` and `priority`.

**Draft the new rules.** `subTransactionId` identifies the outflow (disposal) sub-transaction. Inside each rule, `disposedLotSubTransactionId` identifies the inflow (acquisition) sub-transaction that serves as the cost lot, `amount` says how much of that lot to dispose, and `priority` gives the processing order, with 1 processed first.

```json
{
  "subTransactionId": "12345",
  "specIdRules": [
    {
      "disposedLotSubTransactionId": "67890",
      "amount": 1.5,
      "priority": 1
    },
    {
      "disposedLotSubTransactionId": "67891",
      "amount": 0.5,
      "priority": 2
    }
  ]
}
```

Here disposal 12345 takes 1.5 from lot 67890 first and then 0.5 from lot 67891.

**Confirm, then execute.** The skill tells Claude always to confirm with the user before running `setSpecIdRules`. The call replaces all existing rules for the given outflow sub-transaction, so earlier rules for that disposal don't survive unless they are in the new list.

```graphql
mutation SetSpecIdRules(
  $subTransactionId: ID!,
  $specIdRules: [SpecIdRuleInput]!
) {
  setSpecIdRules(
    subTransactionId: $subTransactionId,
    specIdRules: $specIdRules
  ) {
    success
  }
}
```